# Design note: a local mirror of plugin archives

**Goal.** Keep one copy of every plugin version in a Claude Enterprise organization, fetched through the Plugins API with an Enterprise Admin API key that holds `read:plugins`. This design does not apply to Claude Platform (Claude Console) organizations or to organizations with HIPAA readiness enabled, which cannot use the API.

**Where the files come from.** `GET /v1/organizations/plugins/{plugin_id}/versions/{version}/content` responds with the stored `.zip` archive and the header `Content-Type: application/zip`.

**Storage key.** The mirror saves each archive as `{plugin_id}_{version_id}.zip`. It ignores the file name in `Content-Disposition`, which is built from the plugin's name and is not unique, so two downloads saved under it could collide.

**Fetch policy.** Once a version is in the mirror, it is never requested again. Its files cannot change, and every download uses up part of the limit on read requests.

**Discovery.** The mirror remembers which version IDs it has seen. When a plugin's `served_version_id` or `latest_version_id` holds an unfamiliar value, the job calls `GET /v1/organizations/plugins/{plugin_id}/versions` and downloads whichever listed versions are missing locally.

**Rejected alternative: deriving mirror state from the Activity Feed.** One proposal was to work out what had been fetched by reading the Compliance API Activity Feed. That record has gaps. Downloads of organization-owned plugins' archives never appear in it. For member-owned plugins an event can be recorded, but the Plugins API delivers the files even when the feed logs nothing. The mirror therefore relies on its own index of stored plugin and version IDs.